**Q: With older voice assistants I learned to speak slowly and wait for them to finish. Should I do the same with Claude?**

You can drop those habits. Claude voice mode, a beta feature on all plans, is designed to follow natural speech patterns, so there is no need to slow down or insert artificial pauses.

Waiting for Claude to finish isn't required either. If an answer heads in the wrong direction, start talking, and Claude will stop and listen.

One adjustment does help: when a question has several parts, ask them one at a time. For instance, instead of asking in one breath about interview openers, salary questions, and follow-up emails, raise each topic in turn.